**Advance warning before pay-as-you-go billing starts in Claude**

Subscribers who want to know when Claude is about to start charging beyond their subscription do get notice. On a Pro, Max, or Ultra plan, Claude displays a message as included usage runs low, whether the limit in question is the session limit or a weekly one. This message is the notification that you're approaching your usage limit. It comes before the switch to usage credits, the pay-as-you-go option that keeps requests working once an included limit has been used up.